**After the TRES invoice matching skill closes one bill, do I have to start over for the next one?**

No. The `tres-invoice-bill-matching` skill in the TRES Finance plugin for Claude Code runs as a loop. In its last step, Step 7, the skill tells Claude to ask "Match another transaction or invoice/bill? (y/n)". A yes restarts the workflow at Step 2, where you identify the next transaction or invoice/bill. Step 1, the check that an ERP (Xero, QuickBooks Online or NetSuite) is connected, is skipped because the ERP found earlier stays cached for the session. A no ends the session with the message "Done. Closed {n} item(s) this session.", where `{n}` is the number of items closed.